A developer who wants to start a session in the Claude Managed Agents beta needs something for that session to reference first. Each session points at a pre-created agent, meaning a configuration already saved on the platform, for example through the bare ID string `agent="agent_abc123"` on session create. Saving that configuration is step one, and the request that does it is `POST /v1/agents`, the operation named CreateAgent.